**Q: I read the vendor's acceptable use policy and found nothing worrying. That covers the AI review, doesn't it?**

No. The `vendor-ai-review` skill in Anthropic's claude-for-legal repository warns that acceptable use policies (AUPs) "flip the frame." An AUP tells you, the customer, what you can't do with the service. It does not tell you what the vendor can do. The skill therefore instructs Claude not to let a clean AUP review substitute for reading the data use and liability terms. Those are the provisions that set out the vendor's side of the deal. If an AUP is the only document provided for review, the skill has Claude ask for the full terms.